**Invalid `signature` on a thinking block I never edited**

*My agent passes Claude's thinking blocks back byte for byte, yet the Claude API returns a 400 that begins `messages.6.content.0: Invalid signature`. Is the signature getting corrupted?*

Look at what comes before the block. When this `invalid_request_error` goes on to say "The block is bound to a different conversation," a thinking block you returned failed the prefix check. The leading `messages.{i}.content.{j}` gives the position of the first block that failed, so in your case it is content item 0 of message 6.

To find the cause, take three parts of the failing request: `system`, `tools`, and the messages ahead of that block. Compare each one with what you sent when the model originally produced the block.